Priya runs developer tooling at a logistics company. Her team has built a dozen internal Claude Code plugins, but engineers rarely find them, and she keeps posting reminders in the team chat that nobody reads. She wants Claude Code itself to point people to the right plugin while they work.

The setting for this is `pluginSuggestionMarketplaces`, which goes in the managed settings her organization deploys. It names the marketplaces (the sources users install plugins from) whose plugins may appear as contextual install suggestions. These show up in two places: spinner tips, and pinned at the top of the **Discover** tab in `/plugin`. Each suggestion comes from the plugin's `relevance` declaration in its marketplace entry.

```json
{
  "pluginSuggestionMarketplaces": ["acme-corp-plugins"]
}
```

The name counts only if the marketplace is registered on the machine and the same managed settings declare its source.